**How to export one day of plugin usage from the Claude API**

These steps collect per-plugin install and invocation figures for a single day through the beta Get Plugin Usage endpoint, which covers Claude Code, Cowork, and Chat and Cowork unified (Cowork's features inside claude.ai chat).

1. Obtain an API key with the `read:analytics` scope, which the endpoint requires.

2. Pick the day. The `date` parameter is a UTC date written as YYYY-MM-DD, and the earliest accepted value is 2026-01-01. Data typically lags by one day, though the lag varies by query. If the date is too recent, the error names the latest available day, which can be used for the retry.

3. Request the first page. `limit` sets the page size anywhere from 1 to 1000 and defaults to 100.

```http
GET /v1/organizations/analytics/plugins?date=2026-03-10&limit=1000
```

Rows come back sorted by plugin name.

4. Fetch the following pages. Copy the `next_page` value from the response into the `page` parameter. The cursor is opaque, so pass it along unchanged instead of building one by hand.

```http
GET /v1/organizations/analytics/plugins?date=2026-03-10&limit=1000&page={next_page}
```

5. Allow for revisions. A day's figures may change by a few percent over the following days, so a stored export of a recent date can differ slightly from a later pull.

To cover several days in one result, replace `date` with `starting_date`, an inclusive UTC start in the same format and with the same 2026-01-01 floor. That switches the endpoint to range-rollup mode, as on the analytics `/skills` endpoint, giving one row per entity aggregated over the whole range. A request uses one of the two parameters and never both.